**Q: My agent is configured through the `ant` CLI. To run it for each user request, should my backend shell out to `ant` as well?**

Use an Anthropic SDK for that part. Sessions and events are the data plane of the Claude API: dynamic resources driven by your application on every task or every turn. The Anthropic CLI (`ant`) reaches the same API, so shelling out is possible, but these calls are meant to live in application code. The usual flow is to create a session per task with `sessions.create()`, stream its events with `events.stream()`, and send events with `events.send()`, reacting to tool calls and integrating the results into your product. Keep `ant` for the static side, such as agents and environments.